The Claude Cookbook orchestrator-pattern notebook, published July 2, 2026, builds a two-model Managed Agents team: a frontier orchestrator that plans and synthesizes, plus cheap workers that read web pages. On the authors' runs, 84-98% of the team's input tokens were billed at the cheap worker rate. Those runs were made before the notebook moved to the `multiagent_20261001` type, so the range describes that earlier configuration.